**Does Claude read my project's description?**

*I wrote a detailed description when I created a project in Claude, explaining the tone I want, and Claude seems to ignore it. Did I set it up wrong?*

The setup was probably fine, but Claude has no access to a project's name or description. To create a classic project, you hover over the left side of your account and click "Projects" (or go straight to claude.ai/projects), click "+ New Project" in the upper right corner, and enter a name and description. Neither of those two fields reaches Claude. Guidance on tone belongs in the project instructions, which you add with "Set project instructions" and which Claude uses for all chats in that project.